**`preferredNotifChannel` and the `Notification` hook in agent view**

`preferredNotifChannel` is the Claude Code setting that governs notifications, and agent view uses the same one as the rest of the product. Agent view is the research-preview list of background sessions opened with `claude agents`; while it is open, it notifies you about local sessions. Each of those notifications also fires the `Notification` hook, with a type of either `agent_needs_input` or `agent_completed`.